Paid Claude subscriptions offer additional usage beyond the free Claude plan, along with additional features. Anthropic has several of them, and they are described on the Plans & Pricing page at claude.com/pricing. Upgrading to one is the way to increase usage limits for a person who has been using Claude for free.